Two school-district IT leads are comparing screens over a call. Both manage plugins for Claude Enterprise organizations, and both have opened the details of a plugin their district uploaded. Tomás scrolls down and sees headed sections, while Wen sees a row of tabs and assumes she is missing information.

Nothing is missing. In Claude's **Organization settings**, an item's page presents the same information in one of two forms, depending on where it was opened. Opened from the **Inventory** tab of **Plugins & skills**, the page for a plugin or skill has sections such as **Connectors & tools** and **Version history**. Opened from the **Plugins** page, which appears in the layout with a Library group, the page shows that information on tabs. Tomás came from Inventory, and Wen came from Plugins, so she finds the same details by moving between tabs.